**Q: What happens if I delete the original message that started a Claude Tag thread? Does that undo the work and erase the history?**

It ends the session but undoes and erases nothing. When the first message of a Slack thread is deleted, Claude Tag stops working there and the session closes, whether or not the thread has replies. Anything Claude already pushed or posted persists. To pick the task back up, you start a new thread. Closing archives the session rather than deleting it, so the transcript, including the message you removed, stays with the channel's Claude data until that data is deleted. If you only want to halt Claude and keep the session, use **Stop** on the working indicator in a channel thread.